# Design Note: Chats, Projects and the Scope of Deletion in Claude Enterprise Retention

On the Claude Enterprise plan, custom data retention controls delete stored data once it reaches the end of a retention period chosen by a Primary Owner or Owner. This note describes how far each deletion reaches.

## Three kinds of objects

A chat is a conversation with Claude. An artifact is a piece of content that sits within a chat. A project is a container that can hold chats, and therefore the artifacts in them. Deleting a container removes what it contains.

## When chats expire

All chats at the end of their retention period are deleted, and this includes chats within projects. Any artifacts in those chats are deleted with them.

## When projects expire

Project deletion has the wider reach. Each project at the end of its retention period is deleted, and so are any chats and artifacts inside it.

## When both periods are set

Custom periods set for projects supersede custom periods set for any chats. The project period is therefore the more consequential of the two choices: it takes precedence over the chat period, and its expiry removes the project with all of its chats and artifacts.

## Observing the result

Deleted data is gone permanently, so the audit logs are the place to review what happened. All retention-related actions and changes are recorded in them automatically, and they can be used to monitor both data deletion events and changes to retention settings.